**The options table in a measured latency search**

A measured latency search is a staged way to speed up a Claude API workload. Many possible changes, called levers, are weighed against each other on an eval that covers the workload, within an approved budget. The levers include caching, model, effort, thinking and fast mode. The record of how each one fared is the options table, which gives every lever that was looked at exactly one row under this header:

```
Option | What it moves | Status | Result: seconds, quality, cost | Note
```

The first two columns name the lever and say what it affects. Status then holds one of four values: kept, dropped, can't tell, or not tried. Because "not tried" is among them, a lever that was considered and skipped still gets its row.

Result is written relative to the baseline, meaning the setup in use today. The search runs in passes, and each pass runs a set of configurations over the same tasks, interleaved, with the baseline always among them. The Result cell opens with the lever's ratio to the baseline of its own pass and the interval around that ratio. Quality comes next, then cost per task.

Note, the last column, carries two pieces of context. It says by which route the lever was measured, and where the lever is a trade, it says what is given up in exchange for the speed.